**Troubleshooting: the agent is hardly faster after switching to PTC**

**Symptom.** An agent on the Claude API now uses Programmatic Tool Calling (PTC), meaning Claude calls its tools from code in the code execution environment. Elapsed time and the number of API calls look almost the same as before.

**A precedent.** The Claude Cookbook's PTC tutorial (November 24, 2025, Python, claude-sonnet-4-6) recorded this pattern. Its comparison table gave 35.38 seconds for traditional tool calling and 34.88 seconds for PTC, only 1.4% less, and it listed 4 API calls for each. The improvement in that run came chiefly in tokens.

**What to measure.** Record API calls, total tokens and elapsed time for both versions. The tutorial placed these in a pandas DataFrame and derived two percentages with the expressions below, where the `_ptc` variables hold the PTC run and the others hold the traditional run:

```python
(total_tokens - total_tokens_ptc) / total_tokens * 100
(elapsed_time - elapsed_time_ptc) / elapsed_time * 100
```

**Why tokens moved when time did not stand out.** Preserving context was the leading benefit in the expense example. Hundreds of line items were fetched by Claude's code, which then parsed the JSON, applied a status filter, summed by category and compared the sums with budget limits. None of the raw data or metadata was sent through the model's context window.

**If tokens also stay flat.** Check whether the workload matches what PTC serves best. The strongest fit is a large, metadata-rich dataset that calls for filtering, parsing or aggregation, or a tool whose unprocessed output would clutter the model's context.